**Reproducing a bug at an exact commit**

To have an agent investigate code exactly as it stood at one commit, give the session that commit's SHA. A `github_repository` entry in the `resources` of a Claude Managed Agents session (beta) otherwise uses the default branch, or a named branch via `{type: "branch", name: "..."}`. Both the commit and branch choices are values of `checkout`:

```json
"resources": [
  {
    "type": "github_repository",
    "url": "https://github.com/owner/repo",
    "authorization_token": "ghp_...",
    "checkout": { "type": "commit", "sha": "..." }
  }
]
```